# How to route Claude Code through a gateway and expose a gateway model

These steps send Claude Code requests through a proxy or gateway and add one of its models to the `/model` picker. The shell lines are for macOS, Linux, or WSL, and the values are placeholders.

```bash
export ANTHROPIC_BASE_URL="https://gateway.example.com"
export ANTHROPIC_AUTH_TOKEN="<token>"
export ANTHROPIC_CUSTOM_HEADERS=$'X-Team: search\nX-Project: indexer'
export ANTHROPIC_CUSTOM_MODEL_OPTION="<gateway-model-id>"
export ANTHROPIC_CUSTOM_MODEL_OPTION_NAME="Gateway model"
export ANTHROPIC_CUSTOM_MODEL_OPTION_SUPPORTED_CAPABILITIES="effort,thinking"
claude
```

1. **Point at the gateway.** `ANTHROPIC_BASE_URL` overrides the API endpoint. Because this host isn't `api.anthropic.com`, Remote Control is disabled, matching what happens on Amazon Bedrock, Google Cloud's Agent Platform, and Microsoft Foundry.
2. **Supply the token alone.** `ANTHROPIC_AUTH_TOKEN` fills the `Authorization` header, and Claude Code puts `Bearer ` in front of the value for you.
3. **Add any extra headers.** `ANTHROPIC_CUSTOM_HEADERS` takes `Name: Value` pairs, one per line. Check pasted text: in v2.1.227 or later, a curly quote, a zero-width space, or another character that an HTTP header can't carry fails the request, and the error identifies the pair by position.
4. **List the model.** `ANTHROPIC_CUSTOM_MODEL_OPTION` adds the ID as a custom picker entry and leaves the built-in aliases in place. The comma-separated capabilities variable declares what the model supports.
5. **Label the entry.** The name variable sets its display name. If you omit it, the picker shows the model's name when Claude Code recognizes the ID, and the ID itself otherwise. This example omits `ANTHROPIC_CUSTOM_MODEL_OPTION_DESCRIPTION`, so the description defaults to `Custom model (<model-id>)`.